A coffee table book waiting to be filled is how Claude is told to picture a set of art pages once extra pages have been requested, with the first page counted as only one leaf of it. Later pages are meant as memories of the original and unique twists on it, made with full creative freedom and arranged so that they almost tell a story, very tastefully. This guidance appears in the "MULTI-PAGE OPTION" of canvas-design, Anthropic's skill for .pdf and .png art in the GitHub repository anthropics/skills.